A museum's audio-guide team has an exhibition catalog PDF and wants a short Python script that stores it with Anthropic once, so later requests to Claude can point to it. The developer needs the exact call and the place to find the resulting ID.

The Python SDK method for the Claude Files API is `client.files.upload`. Its `file` argument takes a tuple of three items: the filename, a file object opened in binary mode (`"rb"`), and the MIME type.

```python
uploaded = client.files.upload(
    file=("document.pdf", open("/path/to/document.pdf", "rb"), "application/pdf"),
)
file_id = uploaded.id
print(file_id)
```

For the catalog, the developer swaps in its own name and path and keeps `application/pdf`. The identifier is read from `uploaded.id`. That value is what later Messages requests pass as `file_id`, for a PDF inside a `document` content block.